Each night a job board converts thousands of postings into database rows, obliging the model to call one specific function every time. On Claude Fable 5.1 the batch fails, and so does the token-count check before it:

```
tool_choice: type "tool" and "any" are not supported for this model.
```

Forced tool use, meaning `tool_choice: {type: "any"}` or `{type: "tool", name: ...}`, returns this 400 on Claude Fable 5.1/5.2, Claude Mythos 5.1/5.2, Claude Opus 5.5/5.6 and Claude Sonnet 5.5/5.6. The rule covers `count_tokens` and Batches as well as ordinary Claude API requests.

Two alternatives exist. One is structured outputs. The other keeps the tool, instructs the model in the prompt to call it, sets `strict: true` for schema-valid arguments, and sends:

```json
{"tool_choice": {"type": "auto"}}
```